**Comparison: three macOS scenarios by purpose, interface and integration**

The Zoom plugin, a partner-built Claude plugin for planning, building and debugging Zoom integrations, lives in the anthropics/knowledge-work-plugins repository on GitHub. Among the high-level scenarios it gives for the Zoom Video SDK on macOS are the pro desktop collaboration client, the support command center, and internal operations and runbooks. The table sets their descriptions side by side.

| | Pro desktop collaboration client | Support command center | Internal operations and runbooks |
|---|---|---|---|
| Type of session | Share-heavy sessions | High-volume escalation sessions | Controlled sessions for incident response and executive communications |
| Interface described | Multi-pane participant layout, advanced controls, desktop-focused UX | Agent desktop app | None specified |
| Integration named | None specified | Internal case/ticket panels | Detailed telemetry and recovery procedures |

Session type is the quickest way to tell them apart. Heavy sharing points to the collaboration client, a large number of escalations points to the support command center, and incident response or executive communications points to the operations scenario.

The remaining rows show where each description spends its detail. The collaboration client is characterized by its interface: participants laid out across several panes, advanced controls, and a user experience focused on the desktop. The support command center is characterized by its user, the agent, and by its connection to the internal panels for cases and tickets. Internal operations and runbooks is characterized by control over the session and by two integrated elements, detailed telemetry and procedures for recovery.